Message history in the Claude SDK tool runner (beta) is managed by the runner unless you step in. After each tool-call turn, it appends the assistant message and any tool results on its own. You take over by modifying the runner's messages from within the loop body, using a method that depends on the SDK. Three goals call for it: retrying a turn by discarding the response and resending, injecting a follow-up message, and building the tool result yourself.